Work products can outlive the sessions that made them. Take a project in claude.ai's new projects experience where one session published an artifact, another left a file on a self-hosted runner, and a third left a file on a user's computer. Remove the project, and the artifact and both files still exist. None of them is deleted by Delete project, the Compliance API endpoint offered only to Claude Enterprise organizations.